Porting a comic-book archive's importer from Python to Go, a developer wonders where the handler for failed conversions belongs. The importer reads items from a Model Context Protocol (MCP) server, and a few of them are links to other resources or have unusual formats.

The Anthropic SDK's client-side MCP helpers, which convert MCP types to Claude API types, fail when a value isn't supported by the Claude API. Unsupported content types, MIME types, or resource links can trigger this. The failure is named `UnsupportedMCPValueError` in Python and the other SDKs with helpers, apart from three. Java and C# call it `AnthropicInvalidDataException`, and Go calls it `UnsupportedValueError`.

Go also delivers it differently: the failure is returned as an error instead of being thrown, so the port checks the error returned from calls such as `mcp.ResourceToBlock(resource)`. To avoid the resource-link case, resolve those links with the MCP client before converting.